To steer Claude toward Wolfram Alpha and keep commentary about result quality out of the answer, the Claude Cookbook's Python recipe (published April 3, 2024) surrounds each user question with two instructions. The wrapped text becomes a single user message, sent to `claude-haiku-5-5` along with the tool definitions and a limit of 4096 tokens. Inside `chat_with_claude`, the request is made with the SDK method `client.messages.create`.

```python
def chat_with_claude(user_message):
    prompt = f"""Here is a question: {user_message}. Please use the Wolfram Alpha tool to answer it. Do not reflect on the quality of the returned search results in your response."""
    message = client.messages.create(
        model="claude-haiku-5-5",
        max_tokens=4096,
        tools=tools,
        messages=[{"role": "user", "content": prompt}],
    )
```